**Advice column: "Do I have to write code to see who uses Claude?"**

*I run training at a company on Claude Enterprise. I'd like to know how many people use Claude and which features caught on. I don't program. Must I find a developer?*

Not necessarily. The Analytics dashboard in claude.ai, at https://claude.ai/analytics/activity, displays engagement and adoption data inside the product. It is the alternative to fetching that data programmatically.

A developer becomes useful when you want the numbers delivered into your own tools. The route for that is the Claude Enterprise Analytics API, and it helps to ask for its data by name.

For the headcount question, ask for *activity summaries*. They give daily, weekly, and monthly active users for the whole organization, along with seat counts and pending invites.

For the features question, ask for *project, skill, and connector usage*. These breakdowns show adoption of classic projects, the new projects experience, skills, and connectors.

If you want detail per person per day, ask for *user activity*. For chat it counts conversations, messages, projects, files, and artifacts. It also covers Claude Code, Chat and Cowork unified (chat activity and Cowork sessions), and other Claude products.

Two neighboring questions belong elsewhere. When someone asks about tokens consumed and money spent rather than product analytics, point them to the Usage and Cost Analytics API, which serves Claude Enterprise and Claude Console organizations alike. Governance and auditing work, meaning individual user actions, raw activity events, and conversation content, is the territory of the Compliance API.